The layout principles of the data-visualization skill in Anthropic's Data Analyst plugin tell the chart maker to reduce chart junk, meaning gridlines, borders and backgrounds that don't carry information. They ask for white space so charts are not crammed together. They also say to sort categories by value, not alphabetically, with an exception for categories that have a natural order, such as months or stages.